# How to Follow Live Transcription in the Zoom Meeting SDK for Windows

These steps follow the C++ captions example in the Zoom plugin (`partner-built/zoom-plugin` in `anthropics/knowledge-work-plugins`). Live transcription is the SDK's automatic speech-to-text feature, and its events reach a listener class derived from `IClosedCaptionControllerEvent`.

**1. Track the state.** Override `onLiveTranscriptionStatus` and switch on its `SDKLiveTranscriptionStatus` argument. The example covers `SDK_LiveTranscription_Status_Stop`, `SDK_LiveTranscription_Status_Start`, `SDK_LiveTranscription_Status_User_Sub` and `SDK_LiveTranscription_Status_Connecting`, which it logs as stopped, started, user subscribed and connecting.

**2. Guard the message pointer.** Messages arrive as `ILiveTranscriptionMessageInfo* messageInfo`, and the example returns at once when that pointer is null.

**3. Keep complete messages only.** `GetMessageOperationType()` returns an `SDKLiveTranscriptionOperationType`. The example skips partial or streaming messages by reading text only when the value is `SDK_LiveTranscription_OperationType_Complete`. It applies this test in both `onOriginalLanguageMsgReceived` and `onLiveTranscriptionMsgInfoReceived`.

**4. Read the fields.** `GetMessageContent()` gives the text as `const zchar_t*`, and the result of `GetSpeakerID()` goes into an `unsigned int`.

**5. Test the content before use.** The text pointer gets its own null check, just as the example tests `ccMsg`, `spokenLanguage` and `transcriptLanguage` in other handlers.

Steps 2 to 5 look like this inside `onLiveTranscriptionMsgInfoReceived`:

```cpp
if (!messageInfo) return;

SDKLiveTranscriptionOperationType opType = messageInfo->GetMessageOperationType();
if (opType == SDK_LiveTranscription_OperationType_Complete) {
    const zchar_t* content = messageInfo->GetMessageContent();
    unsigned int speakerId = messageInfo->GetSpeakerID();

    if (content) {
        std::wstring wstr(content);
    }
}
```